A screenwriting app lets authors say "add a stage direction after this line of dialogue." Nothing in the script should be removed. The developer has been faking it by having Claude replace a line with that same line plus the new text.

For pure additions, the Claude API's text editor tool (`str_replace_based_edit_tool`) offers the `insert` command, which places text at a specific location in a file. There are four parameters. `command` must be `insert`, `path` names the file to modify, `insert_line` is the line number after which the text goes, and `insert_text` is the text to add.

The `input` of Claude's tool request looks like this:

```json
{
  "command": "insert",
  "path": "act_one.txt",
  "insert_line": 42,
  "insert_text": "(She closes the door.)\n"
}
```

The app reads these four fields and adds the direction after line 42 itself, since the tool runs in the developer's environment.